`iamcredentials.googleapis.com` is the API behind acting as a service account, a request made only when a Claude Tag Google Cloud identity connection names one. If the service account's project is inside a VPC Service Controls perimeter that restricts this API, add an ingress rule for it in that project and allow the federated identity. The rule admits that identity from any network, while IAM still decides which service accounts it can act as.